**Review questions: text search and graph signals for a fraud-review agent**

These questions cover Python helpers in the Claude Cookbook's MongoDB Atlas recipe for Claude Managed Agents (June 22, 2026).

**What does `build_lexical_pipeline` return?**
It returns a full-text `$search` stage, a `$limit` stage and a `$project` stage. The first two are:

```python
[
    {"$search": {"index": search_index, "text": {"query": query, "path": LEXICAL_PATHS}}},
    {"$limit": limit},
]
```

`LEXICAL_PATHS` names the fields that are searched.

**In which direction does `build_graph_pipeline` travel?**
It moves from sender to recipient. A `$match` on `sender.account_number` selects the account's outgoing transactions. `$graphLookup` then begins at `startWith: "$recipient.account_number"` and links `connectFromField: "recipient.account_number"` to `connectToField: "sender.account_number"`. Matches are collected under `as: "chain"` and tagged by `depthField: "depth"`. By default, `maxDepth` is 4 and the collection is "transactions".

**A chain has two transfers, of 7000 and 6500, and the second goes to the seed account. What does `summarize_ring` report?**
The seed account is the one where the traversal began. Since a recipient equals it, `circular_flow` is true, and so is `suspicious_patterns`. `layering` is false and `network_size` is 2.

**A chain has four transfers of 800, none returning to the seed account. Is it layering?**
No, because `layering` needs at least 5 transfers under 1000. `suspicious_patterns` is still true, since a `network_size` of 3 or more is enough to set it.

**How do `network_size` and `unique_accounts` differ?**
The first counts entries in the chain. The second counts the distinct sender and recipient account numbers found in those entries.